**The two cases for `always_ask`**

`always_ask` is the exception among permission policies in Claude Managed Agents (beta), where `auto` is recommended for most tools. It takes the place of `auto` in a tool's `permission_policy` when either of two conditions holds. The first is that the tool makes changes outside the sandbox that you cannot undo. The second is that end-user text relayed to the agent should not, on its own, be enough to make the tool run. One condition is sufficient.